Lost writes can appear when many Modal sandboxes write many sessions at the same time, according to the Modal hosting guide for the research agent in Anthropic's claude-cookbooks repository. The guide ties this warning to the explicit commit semantics of `modal.Volume`, the default storage. For workloads that actually see such losses, its recommended fix, also used by the Tier 3 Kubernetes deployment, is a `SessionStore` backed by Modal `Dict` or an external store.